**Code review: a follow-up turn that drops Claude's reasoning**

This Python snippet continues a Claude Messages API conversation on `claude-opus-5-6`. Here `first` is the previous response from `client.messages.create`, and `messages` is the conversation list.

```python
answer = [b for b in first.content if b.type == "text"]
messages.append({"role": "assistant", "content": answer})
messages.append({"role": "user", "content": "What if the coupon is $30?"})
```

**Problem.** The filter throws away the thinking blocks, the parts of a response that hold Claude's reasoning from before the answer. Claude keeps that earlier reasoning when the whole response goes back into `messages`.

**Requested change.**

```python
messages.append({"role": "assistant", "content": first.content})
messages.append({"role": "user", "content": "What if the coupon is $30?"})

second = client.messages.create(
    model="claude-opus-5-6",
    max_tokens=16000,
    thinking={"type": "adaptive"},
    messages=messages,
)
```

**On the empty blocks.** The author may have filtered them because their `thinking` text is an empty string. The text is hidden by default, but each block still has a signature, an encrypted copy of the full thinking. Return the blocks exactly as received, including those with no text. If this code later handles tools, the rule becomes a requirement: thinking blocks must be included when tool results are returned.

**Two things to watch after the fix.** First, the retained blocks remain part of the conversation and are counted as input. When they take up too much context, thinking block clearing is the feature that frees the space. Second, be careful with code that rewrites history. An edit to the system prompt, the tools, or an earlier message can invalidate thinking blocks that come later in the conversation.